A DevOps contractor at an agricultural-equipment dealer has a free rack and an afternoon. He has been told to stand up the full agent service on the dealer's servers, and he needs to know the first step.

That step is a conversation. The product he wants is self-hosted Claude Managed Agents, in which an organization runs the whole Managed Agents service on its own infrastructure and stores agents, sessions and session history there. When it launched on November 12, 2026, an organization requested access by contacting its Anthropic account team.

So the contractor should ask whoever manages the dealer's Anthropic relationship to send that request. While waiting, the team can decide which provider the server will send model requests to; Anthropic was the default at launch.